`test-fixtures/corpus/alerts-channel.md` is a file in Anthropic's GitHub repository anthropics/oncall-kit, the On-Call Kit for putting Claude in a team's incident channel. Its heading marks it as invented:

```
# #ci-alerts scrollback (FICTIONAL — test fixture)
```

The body imitates the history of an alerts channel. A typical line gives a date, an alert name and the incident thread that followed:

```
[2026-05-05] 🔔 `mq-depth` FIRING → thread: INC-2012
```

Some lines record an alert that cleared without an incident. The dates, alert names and INC numbers are all sample data and describe no real events.